**My manager's rule is "always buy the strongest model." Doesn't that settle it for Claude Fable 5.2?**

Not as a first step. Claude Fable 5.2 is indeed Anthropic's most capable model open to all customers, and it is built for demanding reasoning and long-horizon agentic work. For most workloads on the Claude API, though, the recommended starting point is Claude Opus 5.6 (`claude-opus-5-6`).

Let your evals, meaning the test set that scores output on your own tasks, decide. Run them on Claude Opus 5.6, then raise the effort setting and run them again. If results at higher effort still fall short, move to `claude-fable-5-2`. Price is a reason to follow that order: Claude Opus 5.6 costs $4 input and $20 output per million tokens, against $8 and $40 for Claude Fable 5.2.